**Q: If I attach the long-term token Deny to my own IAM user, then generate a long-term Bedrock API key in the console as a test, it should be blocked. Correct?**

No, that attachment won't catch it. A long-term bearer token, the kind of Amazon Bedrock API key that lasts until its expiration date or forever without one, carries the permissions of the IAM user it belongs to. The Amazon Bedrock console creates a new IAM user for every long-term token, so your test key belongs to a fresh user, and a Deny on your user doesn't apply to it.

To cover tokens generated later, including those used with Claude in Amazon Bedrock, attach the policy as a service control policy (SCP) on the member account in AWS Organizations, which includes new users.